Your cloud's audit log is where use of a customer-managed encryption key (CMEK) becomes visible. It can capture every operation Anthropic performs with the key, which wraps and unwraps the data keys for your stored Claude data. Some setups require you to switch this logging on yourself, and there it is a setup prerequisite. When reviewing AWS CloudTrail, be aware that certain entries are expected errors.